**`sample_size_calculated` and leftover result files**

`sample_size_calculated` is a flag that the clinical-trial-protocol skill (Anthropic's life-sciences repository) tells Claude to set to false when the sample size calculation was not performed. Three related rules apply in that situation. Claude does not use a `waypoints/02_sample_size_calculation.json` left from an earlier run. Wherever the calculation results or that file would be used, it substitutes the enrollment target from similar trials. Wherever the calculation would be reported as completed or the file as created, it says the calculation was not performed.